**Q: I'd have guessed nimble startups get the biggest shift toward strategic work from AI agents, more than large firms. True?**

The 2026 State of AI Agents Report found the reverse. Enterprises were the most likely to say that employees spent more time on strategic or creative work since deploying AI agents, at 70%, versus 65% of mid-market companies and 57% of startups and small and mid-sized businesses (SMBs). Enterprises also led on learning new skills: 74% reported more employee time there, compared with 71% of mid-market companies and 63% of startups and SMBs. Across all respondents, the totals were 66% for strategic or creative work and 70% for learning new skills.